**From Claude Sonnet to Claude Opus 5.6: three starting points**

Moving Messages API code from a recent Sonnet model to Claude Opus 5.6 raises the price of both input and output. That holds for Claude Sonnet 5, Sonnet 5.5 and Sonnet 5.6 alike. The three differ in what happens to request settings.

Claude Sonnet 5.6 shares the most. Thinking settings and tool choice settings transfer, and `medium` is the default effort level on both models. What remains is to check the data retention requirement of Claude Opus 5.6 and to look for Sonnet models that the code names as an advisor (for the advisor tool, which is in beta) or as a fallback. Any such Sonnet model has to be replaced.

Claude Sonnet 5.5 code meets a thinking restriction, among other changes. Claude Opus 5.6 rejects the thinking type `between_tools`. Relative to Sonnet 5.5, Claude Opus 5.6 also brings a data retention requirement and starts from a lower default effort.

Claude Sonnet 5 code loses two controls. On Claude Opus 5.6, thinking cannot be disabled and a tool call cannot be forced. The default effort is lower than on Sonnet 5 as well, and these are not the only differences.

Older code takes an extra stage. A project on a Sonnet model earlier than Claude Sonnet 5 should go through the Claude Sonnet migration guide first, before working on the move to Claude Opus 5.6.